The countdown widget in a screenwriting tool's admin panel shows "NaN days left" for some of Anthropic's messages. The developer had assumed that each message carries a due date and concerns one case.

Neither assumption holds. These messages are Safety Notices, read through the Safety Cases API (in beta, part of the Compliance API). A Safety Notice can be about one Safety Case, several, or the organization as a whole. It can ask for an answer by the time in `respond_by`, and that field is `null` when there's no deadline, so the widget should hide the countdown then.

Safety Notices also can't be the panel's only list of pending work. An open Safety Case with no file in the Case bucket, where Anthropic can write Safety Case files, gets no automatic reminder. The panel should poll Safety Cases directly and count 7 calendar days from each `created_at`.